Client-side fallback reaches a different number of models on each AWS option. The Claude SDK middleware, which retries refused requests on models you list, is in beta on the Messages API for eight models on Amazon Bedrock, eleven on Amazon Bedrock (bedrock-runtime), and nine on Claude Platform on AWS. Six models are common to the three lists: Claude Fable 5.1, Fable 5, Opus 5.5, Opus 5, Sonnet 5.5, and Haiku 5.5.